**Is there a `cancelled` or `timeout` status for tool results?**

There isn't. On the Claude API, the `status` field of a `tool_result` block has exactly three values:

- `running`: the call is still in progress and accepts more results.
- `completed`: the call has ended.
- `failed`: the call has ended with an error.

So two of the three values end a call, and details such as a timeout belong in the `content` text. Writing `completed` is optional, because a block with neither `status` nor `is_error` means the same thing. After a final result, send nothing more for that call and drop any output that arrives later.

```json
{
  "type": "tool_result",
  "tool_use_id": "toolu_01",
  "content": "The job timed out before it finished.",
  "status": "failed"
}
```